An unknown cost and a zero cost are different things, and a custom results page for an eval hillclimb on a Claude app keeps them apart. The page, created in addition to `report.html`, computes its numbers from the run's files and never has them typed in. When a cost cannot be computed, writing `$0` is ruled out, and the text shown in its place is "not measured".